**Q: With `managed-only` set in Claude Code, nothing except the organization's `CLAUDE.md` can reach the context, yes?**

Not quite. `managed-only` is one of the four values of `instructionFiles`, the option of Claude Code's built-in agents-md plugin. In this mode the plugin drops the project's checked-in and private instruction files, along with the person's own, from the context. The organization's managed `CLAUDE.md` stays, but so does the engine's memory.

There is also a gap. The engine attaches nested `CLAUDE.md` files when a `Read` happens, and those attachments are not an event yet. They still arrive under `managed-only`.